An accessibility specialist reviewing a demo todo app asks which kinds of problems its automated checks would catch, and whether unlabeled inputs are among them.

The Verifiable React sample in Anthropic's anthropics/cwc-workshops repository has four pluggable verifiers in `src/verify/verifiers/`. Each is independent of the components. It inspects a mounted unit (a component or feature rendered on the page) and returns structured `Check`s.

The `schema` verifier checks that props match the unit's Zod schema. The `invariants` verifier checks that the predicates the unit declared hold. The `dom-contract` verifier checks that the `data-verify-*` attributes are present and self-identifying. The `a11y` verifier answers the specialist's question: it checks that buttons are named, inputs are labeled and images have alt text.